Where an app runs decides whether the API can retry its refusals. Messages API calls on the Claude API qualify, and so do those on Claude Models on Google Cloud (Anthropic managed), provided that the model is a supported one. Work done through Managed Agents does not qualify. Qualifying calls also send a beta header value, either `server-side-fallback-2026-06-01` or `server-side-fallback-2026-07-01`. The feature behind these conditions is server-side fallback, which has beta status on both platforms.